**I use Claude Desktop on third-party (3P) and work in WSL most days. I assumed Claude could send my session's files to our managed MCP servers from there like anywhere else. Is that right?**

No, WSL sessions are excluded, and so are SSH sessions. As of Anthropic's December 16, 2026 changelog entry, Claude Desktop on third-party (3P) lets you have Claude send a session's files to the http servers listed in `managedMcpServers`, which holds the managed Model Context Protocol (MCP) servers, and save the files those servers send back. That ability covers sessions other than SSH and WSL. In an SSH or WSL session, the exception applies to both sending and saving.